Elin builds an MCP server in TypeScript for a restaurant group. She has been hashing recipe-costing instruction files by hand so that Claude can fetch them, and Claude still lists none. Her startup code calls `server.connect()` with a Streamable HTTP transport.

For Skills over MCP, the feature that lets an MCP server give Claude skills, the MCP TypeScript SDK (`@modelcontextprotocol/server` 2.5.0) can do the work for her. It declares the Skills extension, computes the digests (the `sha256:` checksums of the files), and answers `skills/list`, `skills/get`, and `resources/read`.

Her startup call explains the empty list. When `server.connect()` is called with a Streamable HTTP or stdio transport, the server refuses `server/discover`, the request whose response declares the extension, and Claude lists no skills. Elin must serve with `createMcpHandler` or `serveStdio` instead. Setup steps are at https://ts.sdk.modelcontextprotocol.io/v2/servers/skills.